**Do all 17 computer tools need a method?**

A desktop driver for Claude can leave out some of the 17 computer tools. Any tool without a method goes to the API marked as disabled, while writing the method is enough to have a tool on, since implemented tools are enabled by default. This is how the computer toolset works in the Python and TypeScript SDKs, where it is in beta and a driver is a subclass of `BetaAbstractComputerToolset20260801`.